**Experienced with A/B tests, new to tuning LLM apps. How many things should change per round when I'm cutting a Claude app's cost against an eval?**

Exactly one. Each round of an eval-driven cost search moves a single lever, for example the model, the effort setting or the prompt, and keeps a frozen arm alongside it. The purpose is attribution. When only one axis moved, a win belongs to that change and so does a regression. Bundle an effort cut with a prompt edit and you get one combined outcome with no way to tell which change helped, which hurt, or whether a gain from one masked a loss from the other. If you have three ideas, schedule three rounds.